**I'm new to this. I want Anthropic's product-management plugin to help me keep an eye on rival products. Does it hook into any tools for that kind of research?**

It has a category for exactly that, called competitive intelligence. Files in the product-management plugin, part of the anthropics/knowledge-work-plugins repository, refer to it with the placeholder `~~competitive intelligence`, which stands for whatever tool you connect in that category. The MCP server that the plugin includes here is Similarweb. Two further products, Crayon and Klue, are listed as other options. They are named alternatives and don't come included, so Similarweb is the only competitive intelligence server that ships with the plugin.